Rogo's BigFinance Bench, a set of open-ended finance research tasks, is graded with 15,656 individual criteria. Those criteria were authored by 52 finance professionals and independently audited by 12 senior reviewers. A task has 17 weighted criteria on average. They assess the quality of the underlying research, the application of financial concepts, and the rigor of the analysis, rather than simply whether the final answer is accurate.